The value `2026-10-21` appears as a request header in the example curl call to `GET /v1/organizations/federation_rules/{federation_rule_id}/workspaces` in the Claude API. It is sent as `anthropic-version: 2026-10-21`. For this endpoint, List Federation Rule Workspaces, which reports where a federation rule is enabled, the `anthropic-version` header takes a string and is marked optional rather than required.